**Q: Two things get called a model's "memory": what it was trained on, and what I send it. Which one does Claude actually look at while writing a reply?**

The text a language model can look back on and reference while it generates new text is limited by its context window. That term names the amount of text available for reference during generation, and it works as the model's "working memory." The training corpus is a separate thing: it is the large body of data the model was trained on. When you build on the Claude API, keep the two apart. The context window describes how much text the model can refer back to as it writes, and it says nothing about the size of the training data.